**New to async tools on the Claude API. What makes a tool call eligible?**

The call has to go to a custom tool, and the request you're sending has to define that tool. An async call is one that your application answers first with a `tool_result` carrying `"status": "running"`, then later with a late result under the same `tool_use_id`. You also need a model that supports async tools and the wait tool in `tools`.

The definition matters throughout the conversation. Suppose Claude calls your `export_report` tool and a later request no longer defines it: that call can't be async. Keep the definition in every later request, even once the call has ended, or the request returns a 400 error. To stop Claude from calling the tool again, use mid-conversation tool changes.